`autoMode.classifyAllShell` is a Claude Code setting introduced in version 2.1.193. It routes all Bash and PowerShell commands through the auto-mode classifier. Without it, only commands matching arbitrary-code-execution patterns go through that classifier. Version 2.1.193 also began showing the reasons for auto-mode denials in three places: the transcript, the denial toast, and the list of recent denials in `/permissions`.